AI Fluency for pK-12 Train the Trainer, a Claude Academy course, supplies the materials for leading a workshop: a slide deck that is ready to run, a facilitator guide, and grade-band exercises. With them, an educator can take a room of colleagues along the same journey that the main course, AI Fluency for pK-12 Educators, follows. The facilitator delivers the session in their own voice.